Go programs that want the whole member list from the Claude Admin API, with the SDK fetching each page, need two names. One is the parameter struct that carries the limit, `anthropic.BetaOrganizationUserListParams`, whose naming pattern the other Admin API parameter types in the Go SDK also follow. The other is the method that receives it after `ctx`, which is `ListAutoPaging` on `client.Beta.Organization.Users`:

```go
users := client.Beta.Organization.Users.ListAutoPaging(ctx, anthropic.BetaOrganizationUserListParams{Limit: anthropic.Int(10)})
```